**Decision guide: where to go next with a Helm-deployed MCP tunnel**

This guide is for operators who have installed MCP tunnels for Claude Platform, a research preview feature, on Kubernetes with the Anthropic Helm chart. Pick the entry that matches the need.

**You want to start using a server behind the tunnel.** Two attachment points exist. Connect the upstream MCP server (one configured under `gateway.config.routes`) to a Managed Agent, or include it in a request to the Messages API.

**You want to tighten the deployment.** Hardening is one of three subjects in Anthropic's security guidance for MCP tunnels. The chart offers a related control: ingress to the proxy pod is already denied by default, and setting `networkPolicy.egress.enabled: true` with `networkPolicy.egress.mcpServers` populated also restricts pod egress.

**You need to replace credentials.** The same security guidance addresses credential rotation. With programmatic access, where the chart's setup component authenticates through Workload Identity Federation, rotate the tunnel token by incrementing `tunnel.tokenVersion` in `values.yaml` and forcing setup to re-run:

```bash
helm upgrade mcp-tunnel \
  oci://us-docker.pkg.dev/anthropic-public-registry/charts/mcp-tunnel \
  --version 2.1.0 \
  -n mcp-tunnel \
  -f values.yaml \
  --set setup.force=true
```

**You suspect a breach.** Breach response is the third subject of the security guidance, so start there.

**Something simply does not work.** When traffic cannot get through, a TLS error appears, or requests are not routed as expected, use Anthropic's troubleshooting guidance for MCP tunnels, which is devoted to diagnosing connectivity, TLS and routing problems. Check the logs of the `mcp-proxy` and `cloudflared` containers as well.